The `ttl` setting of `cache_control` in Claude prompt caching should follow the start-to-start gap, the time from the start of one request to the start of the next one sharing its prefix. Below 5 minutes, use the default 5-minute lifetime. From 5 to 60 minutes, use 1 hour, although Claude Fable 5.2, Claude Fable 5.1, Claude Mythos 5.2 and Claude Mythos 5.1 usually do better on the 5-minute lifetime with keep-alive requests that refresh the entry. Beyond an hour, neither value helps directly.

```json
"cache_control": {"type": "ephemeral"}              // 5-minute TTL (default)
"cache_control": {"type": "ephemeral", "ttl": "1h"} // 1-hour TTL
```